**Why does Atlassian talk about agents as harder than chat? An assistant that summarizes a thread already seems useful.**

Summarizing a thread or drafting an update still leaves the work to a person. Anthropic's Atlassian case study says customers want to hand over the work itself: first-line review of incoming contracts, triage of support tickets, surfacing new sales leads. Consequential, repeatable work like that sets a higher bar, because the agent has to use Atlassian's own capabilities from inside the product, as a person would. Sherif Mansour, Atlassian's Head of AI, said the company is good at building UIs for humans, and the next muscle is making those capabilities usable by agents, so that agents are "an equivalent customer of our software."